Version 3.0.0 of the Anthropic Java SDK is the first release to use Claude API version `2026-10-21`. Every request to the Claude API uses an API version, and in this SDK it is the one that was current when the SDK's major version was released. Adopting a newer API version is therefore done by upgrading to a new major version of the SDK.